A vendor manager juggles contracts for hundreds of software tools. One long-standing data supplier needs a larger commitment, and he would like to fold it into spending that finance has already signed off.

Power Digital, a marketing agency, did this in 2026. A Snowflake customer for five years, it expanded its Snowflake commitment through Claude Marketplace, which lets companies apply part of an Anthropic commitment to partner tools. Because the spend came from an already approved budget, its teams could scale their Snowflake usage quickly.

John Saunders, Senior Vice President, Innovation at Power Digital, said the company manages "hundreds of tools across the company" and that the marketplace brought Snowflake into the same Anthropic commitment. "By the time we asked, the contract was already being drawn up," he said. Buying this way was in limited preview as of September 23, 2026.